**Q: What should I type first to try out the Astronomer Data Agents plugin?**

The plugin's listing in the Claude marketplace suggests six prompts for Apache Airflow and Astronomer work (a DAG is an Airflow pipeline definition):

- "Write a DAG that loads CSV files from S3 into Snowflake on a daily schedule"
- "Debug why my etl_pipeline DAG failed last night"
- "Trace where the orders_fact table gets its data from"
- "Profile the customers table and check data quality"
- "Migrate my Airflow 2 DAGs to Airflow 3"
- "Set up a new Astro project and deploy it locally"

Astronomer Data Agents invokes its skills automatically based on prompts like these, and you can also trigger a skill directly.